**I assume ABC Legal's first group of agent builders were its engineers, right?**

They weren't. CTO Brandon Fuller gathered ABC Legal's 15-person steering committee, drawn from finance, marketing, operations and development, and none of its members were software developers. He had them clone the repository and build Claude Managed Agents using Claude Code. His aim was to prove that non-developers could build production agents themselves, because routing every agent through the dev team would create a bottleneck that capped how fast the whole company could move. The exercise was safe because the committee members were not writing software. They filled in configuration and a prompt, and Managed Agents supplied the runtime.